**Why to save flagged messages right away**

Flagged messages don't stay readable indefinitely, so a tool built on Anthropic's beta Safety Cases API (part of the Compliance API) should fetch and store every message the moment a new Safety Case shows up. The longest a message lasts is 28 days, counted from when the message itself was created, and access can end sooner than that. Keeping the case open buys no extra time. Each read reports the message's expiry in the `content_expires_at` field, next to the `created_at` that it is measured from.